**Q: Just connected Prophecy DataGPT. What should I try typing first?**

The plugin's listing in the Claude marketplace suggests a reconciliation task. The opening prompt is:

"Reconcile this month's invoice export against payments in Snowflake and flag mismatches."

A follow-up then changes the matching rule and asks for a rerun:

"Count anything within $1 as a match, rerun, and share the unmatched list with my AP manager."

The pair illustrates how Prophecy says DataGPT is used: a request made in plain language, and then a change to the workflow, also stated in plain language.